# How to run Claude Code with none of your own configuration (Bash or Zsh)

Use this procedure when a problem survives `claude --safe-mode`, or when you suspect the settings themselves. No Claude Code session should be running when you begin.

**1. Make an empty directory and enter it.**

```bash
mkdir -p ~/claude-clean/empty && cd ~/claude-clean/empty
```

**2. Launch with a fresh configuration directory.**

```bash
CLAUDE_CONFIG_DIR=~/claude-clean/config claude --setting-sources user
```

`CLAUDE_CONFIG_DIR` makes Claude Code use the new directory in place of `~/.claude`, and written this way it affects this single launch. The `--setting-sources user` flag turns off project configuration, for example `.mcp.json`, `CLAUDE.md`, and `.claude/settings.json`.

**3. Confirm that it worked.** The first launch walks you through the first-run setup screens again, which indicates that the clean directory is in effect. Managed settings continue to apply, and logging in with a claude.ai account still loads connectors.

**4. Repeat whatever triggered the problem.** If it no longer happens, your user or project configuration is the cause.

**5. Test your user files.** Copy `~/.claude.json` and the files in `~/.claude` into `~/claude-clean/config`, one item at a time, and see which one brings the problem back.

**6. Test the project.** When none of those files reproduces it, change to your project directory in the same shell and drop the flag:

```bash
CLAUDE_CONFIG_DIR=~/claude-clean/config claude
```